**Compaction gave me a summary block. What are the exact steps to drop the old history and keep going in a message thread?**

These steps apply to the Claude SDK thread helper with compaction at a token threshold, which message threads (beta) support on the Claude API, Claude Platform on AWS, and Claude in Microsoft Foundry.

1. Confirm that the compaction block's `content` is not `null`.
2. Take the helper's params (`thread.params` in Python, `thread.params()` in Java).
3. Set `messages` to one `assistant` message holding that block and nothing else.
4. Start a new thread from those params.

Check `stop_reason` too. If it is `"refusal"`, the helper has taken back the messages you gave to that call, so include them in your next request.